# Style guide entry: session field names across SDK languages

Teams that create Claude Managed Agents sessions (beta) from several languages meet the same fields under different spellings. Two fields cause most search-and-replace slips: the agent reference, and the optional list of events that seeds a session at creation.

| Language | Agent field | Seed events field |
| --- | --- | --- |
| Python | `agent` | `initial_events` |
| Java, PHP | `agent` | `initialEvents` |
| C#, Go | `Agent` | `InitialEvents` |

The spelling changes, and the meaning stays fixed.

**The agent field selects a version.** Agents are versioned resources. An ID passed as a string creates the session on the latest version, and an object pins it to a named version. In Python:

```python
latest = client.beta.sessions.create(
    agent=agent.id,
    environment_id=environment.id,
)

pinned = client.beta.sessions.create(
    agent={"type": "agent", "id": agent.id, "version": 1},
    environment_id=environment.id,
)
```

When translating a call, carry over the form as well as the name. A port that turns the pinned object into a plain ID moves the service from version 1 to whatever is latest.

**The seed field may be absent or empty.** An empty list and an omitted field are equivalent, so a helper that always sends the list needs no special case for zero events. Its caller does need to know the result: only a non-empty list starts the agent loop during creation. In the empty case, a user event has to be sent afterwards before any work begins. Neither Python call above passes seed events, so both sessions need that follow-up event.

On Amazon Bedrock, most standard session samples need changes.